**Archive workspace** is the Claude Console option that deactivates a Claude Platform workspace. It sits in the workspace's **More actions** menu, marked with three dots. The workspace's historical data is kept for reporting after it is archived. Its keys also remain visible through the Admin API, the API for managing workspaces programmatically, which lists them marked as archived. The action can't be undone.